Attached skills in Claude Managed Agents (beta) are filesystem-based expertise resources of two types. Pre-built Anthropic skills handle common document tasks: `pptx` for PowerPoint, `xlsx` for Excel, `docx` for Word, and `pdf` for PDF. Custom skills are ones you author and upload to your workspace. Every workspace already has the pre-built set available, so those four require no upload.